Getting the Claude Code CLI installed globally in a dev container depends on two tools being available in that container, namely Node.js and npm. The installation itself is handled by a devcontainer feature, a component that is listed under `features` in devcontainer.json. Anthropic keeps this one in its GitHub repository anthropics/devcontainer-features, where it is named claude-code.